**Keeping a wide change out of the wrong folders**

Oleg is renaming a billing concept across an old codebase. The edit spans a dozen files, and he worries that Claude Code will wander into the `legacy/` folder or rewrite tests he isn't ready to change.

For any change touching more than two or three files, the recommended practice in Claude Code is to get a plan first. Oleg can switch to Plan Mode, or just ask:

```text
Before changing anything, list the files you'll touch and what you'll do in each.
```

He then reads the list and corrects it in plain English:

```text
skip legacy/, and don't touch the tests yet
```

After the list looks right, he lets Claude execute. The plan costs a few hundred tokens, far less than reverting and regenerating a large, wrong diff.